The `session.start` hook of Claude Code's built-in agents-md mod runs in every mode of the `instructionFiles` option. It passes the start straight through and sends a usage row for the configured mode, which is never awaited, so the session's start never waits on the plugin. On the first start of a load, the hook also logs how a stored `projectInstructions` value is read; `projectInstructions` is the key the option was first stored under.